Testers of an accounting firm's embedded Zoom webinar report that audience members see camera and microphone buttons that do nothing for them. Farid, the front-end developer, wants each person to see controls that match what they can do.

The Zoom plugin's Meeting SDK webinars reference in anthropics/knowledge-work-plugins recommends adjusting the interface by role. For an `attendee`, hide the video controls, since attendees can't send video; show the Q&A panel and raise-hand button; and disable the unmute button until the attendee is promoted. A `panelist` or `host` gets full controls.

```javascript
function setupUI(role) {
  if (role === 'attendee') {
    hideElement('#videoControls');
    showElement('#qaPanel');
    showElement('#raiseHandButton');
    disableElement('#unmuteButton');
  } else if (role === 'panelist' || role === 'host') {
    showAllControls();
  }
}
```

Farid calls `setupUI` with each participant's role, so the audience gets questions and hand-raising while presenters keep everything.